**One shared list works for search and fails for fetch**

A release tracker follows a vendor's changelog at `example.com/changelog`. Its developer reused one list for both web tools, and agent creation failed on the page-fetching tool.

In Claude Managed Agents (beta header `managed-agents-2026-04-01`), only a `web_search` domain can carry a path suffix. A `web_fetch` domain cannot have a path. The suffix may not contain spaces, `?`, `#`, or any of the characters `$ , | ^ !`, which rules out query strings and fragments.

Separate `configs` entries in the Python SDK solve the failure:

```python
[
    {"name": "web_search", "allowed_domains": ["example.com/changelog"]},
    {"name": "web_fetch", "allowed_domains": ["example.com"]},
]
```

Plain hostnames remain the better choice even for `web_search`. The search provider matches a path suffix as a URL pattern rather than as a strict host rule, so `example.com` alone is preferred where the whole site is acceptable.